`task3-valuation.md`, the workflow document for Task 3 (Valuation Analysis) of the initiating-coverage skill in Anthropic's anthropics/financial-services repository, concentrates on execution steps. For deeper methodology it links to `valuation-methodologies.md`, which is the place to look for DCF (discounted cash flow) theory and formulas, details of calculating WACC (weighted average cost of capital), terminal value methods, comparable companies theory and precedent transactions theory.